Moving a customer off the deprecated `org:billing_attribution` scope requires that customer's participation; changing the OAuth app's settings in the Claude Console is not enough. In the Claude Platform Linked billing beta, leave the customer linked, keep the user profile they already have, and repeat the approval flow from their first link, this time requesting `billing:attribution offline_access` so they receive their own tokens. This procedure is called approving again.